# Decision guide: choosing a `microsoftAuthBroker` value

The local Microsoft 365 connector in Claude Desktop on 3P can sign users in to Microsoft Entra in two ways. On Windows and macOS devices that are set up for it, the OS identity broker shows a system account picker and issues tokens with a device identity claim. Device-based Conditional Access policies, such as *Require compliant device*, evaluate that claim. The alternative is the system browser, which those policies block unless the browser supplies the device identity itself. The `microsoftAuthBroker` configuration key selects the route.

**Keep `auto`, the default, when either route is acceptable.** The connector uses the broker where one is available and the browser elsewhere. After a broker error that cannot be recovered, it switches to the browser and stays there until Claude Desktop restarts. A tenant that requires compliant devices then returns `AADSTS53003` on tool calls, unless the browser carries the device identity. Repair the broker requirement that failed and restart the app.

**Choose `disabled` to use the browser every time.** Check your device-based policies first.

**Choose `required` when the refresh token must remain with the broker.** Sign-in fails if the broker is unavailable, and no browser opens. Two limits apply:

- Every device receiving the configuration must already run Claude Desktop 1.49585.0 or later. Older versions interpret `required` as `disabled` and sign in through the browser only.
- Linux has no broker, so the value is not supported there.

A separate key handles the account picker on Windows. With `microsoftAuthDefaultAccount` set to `enabled`, sign-in uses the work account already signed in to Windows. That key has its own requirements, and some users can still see the picker.